Reviewing the literature, gathering related work and checking for prior work are the three jobs named for one research resource on the Claude marketplace. That resource is organized as a knowledge graph, and its subject is research in machine learning and AI. The graph is called Lacuna, and the connector that lets Claude query it is listed as Lacuna Research.